**Q: Am I right that the workflows in Anthropic's marketing plugin are written around types of tools, and don't assume particular vendors?**

Yes. The marketing plugin's `CONNECTORS.md`, in the GitHub repository anthropics/knowledge-work-plugins, calls plugins "tool-agnostic". It explains the term this way: plugins describe workflows in terms of categories, such as design, SEO and email marketing, rather than specific products. In the plugin files, a category appears as a placeholder like `~~design` or `~~SEO`, which stands for whatever tool the user connects in that category. Specific MCP servers do come pre-configured in the plugin's `.mcp.json`, yet any MCP server in the same category works.